**Q: Just confirming before I write the handler: Zoom's 4741 means the token was deliberately revoked, and the user has to go through authorization again?**

Yes, both parts match the error table in the OAuth token lifecycle guide of the partner-built Zoom plugin, published in Anthropic's knowledge-work-plugins GitHub repository. It lists Zoom OAuth error 4741 with the message "Token has been revoked" and the meaning that the token was explicitly revoked. The required action is for the user to re-authorize. Explicit revocation happens, for instance, when an app calls the `https://zoom.us/oauth/revoke` endpoint. The guide notes that revocation invalidates both the access token and the refresh token immediately, so the app has no valid refresh token left to recover with.